**Q: One of our Java services uses `InvokeModel` and a newer one targets `bedrock-mantle`. We'd like a shared build config. How many Anthropic artifacts does Bedrock take?**

One platform artifact: `com.anthropic:anthropic-java-bedrock`, installed alongside the base `anthropic-java` dependency. It serves both Amazon Bedrock endpoints in the Anthropic Java SDK, so the two services differ only in the backend class that they pass to the client.

```java
// InvokeModel API on the bedrock-runtime endpoint
AnthropicClient runtimeClient = AnthropicOkHttpClient.builder()
    .backend(BedrockBackend.fromEnv())
    .build();

// bedrock-mantle endpoint
AnthropicClient mantleClient = AnthropicOkHttpClient.builder()
    .backend(BedrockMantleBackend.fromEnv())
    .build();
```

`BedrockBackend` goes with `InvokeModel` on `bedrock-runtime`, and `BedrockMantleBackend` goes with `bedrock-mantle`. Each class also has a `builder()` method as an alternative to `fromEnv()`.